**I'm in the Enterprise Admin Console and none of the Desktop 3P settings pages will save. What am I missing?**

You probably haven't saved a connection. The other settings pages can be saved only after you do. To configure Claude Desktop:

1. Sign in at claude.ai and switch to the new organization.
2. Go to **Organization settings > Desktop 3P > Connection**.
3. Choose your inference provider and how users authenticate to it.
4. Click **Save changes**.

If you already have a configuration file, you can import it instead. Once the connection is saved, review the other settings pages and save your changes there. This setup requires the Owner or Primary Owner role in the new organization.